Reporting per-round selection scores as the saving for a Claude app inflates the result. The search makes three selections one after another, each on the data that picked it, and together they exaggerate the combined win. The figure to publish instead comes from a pre-registered run of the complete model, prompt and effort configuration, judged on the same quality-band, cost-margin and mechanism gates as each candidate change. That run is Step 5 of the eval-driven cost-reduction search order, the final joint confirm.